**Q: Negative amount means money out, positive means money in, and the top rows of the feed are the newest. Is that how /alts-brief reads transactions?**

It relies on neither shortcut. The `/alts-brief` skill in Anthropic's Claude for Financial Advisors plugin tells Claude to classify each alternative-investment transaction by its type, not by whether the amount is positive or negative, because signs are not a reliable indicator of direction in this data. On ordering, the skill warns that activity may arrive sorted by when it was last edited. An old transaction that was recently edited could therefore sit where a new one is expected. Claude is instructed to sort the activity by trade date itself before describing anything as "recent".